# Tracing the last-value scan by hand on a Claude Sonnet 5.5 reply

A scheduling app asks Claude Sonnet 5.5, through the Claude API, which meeting room fits a group. Structured outputs, which return JSON matching a schema with nothing to extract, are the first choice where available. This app can't use them, so it asks for JSON in the prompt and receives this in the response's `text` blocks:

```text
First try: {"room": "A"} but A seats only 6.
Seats needed [headcount plus guests] come to 9.
{"room": "C", "seats": {"needed": 9, "available": 12}}
```

Before scanning, check `stop_reason`. A value of `"max_tokens"` marks the response as failed. Otherwise read only the `text` blocks and attempt a JSON parse at every `{` or `[`.

| Position | Parse result | Action |
|---|---|---|
| `{"room": "A"}` | Parses | Remember it, resume after its `}` |
| `[headcount plus guests]` | Fails | Move on |
| `{"room": "C", ...}` | Parses | Replace the remembered value, resume after its last `}` |

The inner `{"needed": 9, "available": 12}` is never tried separately, because the scan resumes at the end of the object that contains it. The last value found, room C, is the answer.

Cutting from the first `{` to the last `}` would have captured the draft, the prose and the final object together. Claude Sonnet 5.5 occasionally writes such a draft ahead of its final JSON.

Two rules finish the procedure. When the answer is several values in a row, such as one record on each line, keep the last run of values separated only by spaces, commas or line breaks. Then confirm the expected fields (`room` and `seats` here) and retry once if they're absent. In testing, this method made nearly every response usable without changing its accuracy.